**Decision guide: will this edit replace my MCP OAuth credential?**

Several arguments under `auth.mcp_oauth` in the Anthropic Terraform provider's `anthropic_beta_vault_credential` resource cannot be updated in place. Editing one of them causes a replacement, in which Terraform destroys the credential and re-creates it. These questions cover the OAuth edits that have that effect.

*Are you pointing the credential at a different MCP server?* The sensitive `mcp_server_url` holds the URL of the server that the credential authenticates against, and a new URL replaces the resource.

*Are you turning token refresh on or off?* The optional `refresh` block carries the refresh token configuration for a credential that supports refresh. Adding it to an existing credential replaces the resource, and so does taking it away.

*Are you changing the OAuth client or the endpoint?* Inside `refresh`, `client_id` is the client ID used to refresh the access token, and it can't be changed after the credential is created. The sensitive `token_endpoint` is the URL used for the refresh. A change to either replaces the resource.

*Are you changing the resource indicator?* The optional `resource` argument in `refresh` is the OAuth resource indicator, and changing it replaces the resource. It is separate from the optional `scope` argument, which gives the OAuth scope for the refresh request and has no replacement rule listed.

*Are you changing the token endpoint authentication block?* `token_endpoint_auth` has three optional nested blocks: `client_secret_basic`, `client_secret_post` and `none`. Configuring or removing either of the first two replaces the resource, as does changing `none`.